**My app never shows Claude's reasoning to users. If I hide the thinking text, do I stream faster and pay less?**

Faster, yes; cheaper, no. The `display` field for extended thinking, launched on March 16, 2026, lets you leave thinking content out of Claude API responses for faster streaming. Set `thinking.display: "omitted"` in the request.

Thinking blocks still arrive in the response, but their `thinking` field is empty. The `signature` on each block is preserved, which maintains continuity in multi-turn conversations. Billing is unchanged when thinking content is omitted, so treat `"omitted"` as a streaming speed option and expect no cost savings from it.